A thread that was just rebuilt and is missing again on the next turn points to a conversation the Claude Messages API can't store. Hand-written Python code for message threads (beta `message-threads-2026-08-12`) spots this by remembering where the latest reply came from. A create request made while an earlier response id existed replaced a thread; a continue that succeeds resets the memory. Seeing `thread_not_found` in the "just replaced" state ends threading for the conversation instead of replaying it turn after turn. The flag that holds this state is `replayed`, assigned after a create as:

```python
replayed = previous_id is not None
```